**Q: I ran `ant auth login` earlier. Do I still have to export `ANTHROPIC_API_KEY` before my TypeScript Claude script will work?**

No. A profile created by `ant auth login` is one of three credential sources that the Claude API TypeScript SDK can resolve when you construct the client without arguments. The other two are environment variables: `ANTHROPIC_API_KEY` and `ANTHROPIC_AUTH_TOKEN`.

```typescript
import Anthropic from "@anthropic-ai/sdk";

const client = new Anthropic();
```

This no-argument form is the preferred setup for local development, and it means the key should not be hardcoded in your script. The `apiKey` constructor option is for the case where you must inject a specific key.